**Q: Per-message effort on the Claude API: what's the request shape?**

It has two parts: a system message and a beta header. Effort is the Claude API setting that trades cost against quality, and per-message effort is requested by sending both parts.

Several rules come with it. The system message has to go in a defined place in the conversation. There are rules for when a change takes effect and for how long it holds afterward. The feature has its own errors and restrictions, and it has a specific list of supported platforms and models, so confirm that yours are on it before you ship. The exact header, the placement rule and the support list are at `https://platform.claude.com/docs/en/build-with-claude/effort-per-message.md`.